When AI returns a piece of work, such as an interpretation of survey results, the educator is still responsible for it. They compare it with their own knowledge, make AI's part in it clear to others, and are willing to stand behind the final version. AI Fluency for K-12 Educators, a Claude Academy course, calls this Diligence and sums it up in three verbs: verify, attribute and own. It follows Delegation, the earlier step of choosing what is worth giving to AI.